**Go, Ruby and PHP: memory without a dedicated helper class**

The Go and Ruby SDKs include no helper for the Claude API memory tool, so Anthropic's examples in those languages run the tool-use loop in their own code. PHP takes a middle route and passes your handler closure to `BetaRunnableTool`, a generic wrapper. All three examples choose the operation the same way: they read `command` out of the `input` object of Claude's `tool_use` block, such as `{"command": "view", "path": "/memories"}`. Their stores are in-memory demonstrations that you replace, and they lack the path validation that production needs.